**Why the bearer token is missing from the response**

Someone who saves a bearer token for an MCP server in a vault through POST `/v1/vaults/{vault_id}/credentials` gets back the server URL and the credential type, but no token. That result is expected, since the Claude API never returns sensitive fields of a Managed Agents vault credential (beta). The two-field `auth` object, made of `mcp_server_url` and `type: "static_bearer"`, is the complete response shape for this kind of credential. Its name is `BetaManagedAgentsStaticBearerAuthResponse`.